**Today's decisions on the short Operations page**

Today's decisions is the fourth part of the short Operations page in the Claude for Manufacturing plugin's morning-plant-pulse skill. It shows three decisions at most. The order is fixed: an export failure first, then the machine decision for the worst asset by downtime month to date, then a customer quality hold, then anything else by what is at stake. One line after the decisions names the fixes still waiting and links to the full Operations page.